The shared container is what connects the threads of a Claude Managed Agents (beta) multiagent session. Each thread runs one agent with its own conversation history, and all threads work on the same filesystem. Conversation is not shared: a subagent sees nothing that the coordinator or another thread has discussed. A file written by one thread is therefore available to the next, but the next thread learns its location only from its task. Every delegated task must include the paths of its input files and its output files.